Either a model identifier or a model alias can tell the Claude Models API which model to look up. Both are strings, and both go in the same place: the last segment of the URL path on the Get a Model endpoint. That segment is the path parameter named `model_id`, shown in braces in `GET /v1/models/{model_id}`. No other path parameter exists for this endpoint.